**Answering a `wait` call when the slow tool finishes**

`wait` is the Claude API tool that Claude can call after getting a running result for a slow custom tool, such as a 4-minute `run_tests`:

```json
{ "type": "tool_use", "id": "toolu_02", "name": "wait", "input": {} }
```

The application leaves this call unanswered until the tests finish. It then sends one `user` message that holds a result for `wait` and a second result for `run_tests` (call `toolu_01`) with the outcome:

```json
{
  "role": "user",
  "content": [
    { "type": "tool_result", "tool_use_id": "toolu_02", "content": "A result arrived." },
    { "type": "tool_result", "tool_use_id": "toolu_01", "content": "227 passed, 1 failed: test_login" }
  ]
}
```